**`leftOut` in `ReadMcpResourceDirOutput`**

`leftOut` is an optional number in `ReadMcpResourceDirOutput`, the result of the `ReadMcpResourceDirTool` tool in the TypeScript Agent SDK. That tool lists the direct children of an MCP (Model Context Protocol) directory resource, and a large listing can omit some of them. `leftOut` states how many children were omitted. The field requires Claude Code v2.1.339 or later.

```typescript
leftOut?: number; // how many children a large listing omits; requires Claude Code v2.1.339 or later
```